A waterfall chart, also called a bridge chart, is described in the variance-analysis skill of Anthropic's finance plugin (knowledge-work-plugins repository) as a way to visualize variance decomposition. It shows how one value becomes another through a series of positive and negative contributors, called drivers. The skill gives the chart this data structure, which ends with a check that the numbers reconcile:

```
Starting value:  [Base/Budget/Prior period amount]
Drivers:         [List of contributing factors with signed amounts]
Ending value:    [Actual/Current period amount]

Verification:    Starting value + Sum of all drivers = Ending value
```